**When and where was Anthropic's Code with Claude event in San Francisco?**

Code with Claude San Francisco was held on May 6, 2026, in San Francisco, CA. The event, run by Anthropic, has since ended, and its page on claude.com marks the close with the line "That's a wrap on SF." Anyone who missed the May 6 date in San Francisco is directed to the recorded talks, which include the opening keynote and sessions on Claude Code and Claude Managed Agents.